**Q: Quick check: when I use Figma through Claude to make a diagram, that's a FigJam diagram, correct? And what kinds can it make?**

Correct, the diagrams are made in FigJam. According to Anthropic's January 26, 2026 announcement, the Figma interactive connector lets you prompt to turn text and images into flow charts, Gantt charts or other visual diagrams in FigJam. The starting material can therefore be text or images, and flow charts and Gantt charts are the two diagram types that Anthropic named. Figma opens inside the Claude conversation as an interactive connector, which is built on MCP Apps, an extension to the Model Context Protocol.